**When a Claude feature is marked "Beta" for some model, how do I actually get at it? A concrete case would help me.**

You opt in with a beta header. On Claude Platform, beta headers give access to experimental features and new model capabilities before those become part of the standard API.

Interleaved thinking makes a good example. The feature lets Claude reason about a tool result before its next call. For Claude Opus 4.5 and Claude Haiku 4.5 it is in beta on the Messages API, and the header to send is `interleaved-thinking-2025-05-14`. This particular beta has a second requirement: those two models interleave only with extended thinking, which is deprecated, so the header has to be paired with it.